**Case study: a small-business finance suite on Claude Platform**

A software vendor sells a finance suite with several Claude-based features. Before launch, it classified each as a promptable or non-promptable offering, looking at what end customers (the businesses using the suite) could do.

Expense categorization was settled quickly. A customer submits a transaction and receives a category from the vendor's list, so the feature is non-promptable because of fixed output. The descriptions in the vendor's add-on catalog, written from its own product data for customers who browse, are non-promptable for the same reason.

The fraud check at checkout was also non-promptable. A customer makes a purchase and sees "Approved" or "declined", which means both instructions and output are limited.

The recap of client meetings took longer. As first designed, only the vendor wrote the instructions, and customers couldn't add to or change them, which is the non-promptable version (limited instructions). A later mock-up added a box for prompting edits to the recap. Any route to open-ended output, whether tailoring the instructions in the customer's own words, prompting edits, or opening a chat, makes a meeting recap promptable. The vendor dropped the box.

The assistant for a customer's company documents came last. Customers could ask in their own words and get Claude's answers as written, so it was promptable despite its narrow scope. To be non-promptable, such an assistant would need to answer solely from sources the vendor controls, check each reply against them, and decline everything else. The vendor kept the design and recorded the assistant as promptable.